**Q: Who can switch on the new version of projects for a Claude Enterprise organization? I manage members through a custom role, and everything on the Projects page is locked.**

Being able to manage members only gets you a read-only view. For a custom role, the Projects page in Organization settings requires Owner access (Manage). Owner access is a beta permission that gives a custom role all the admin permissions of an Owner. That page is where the new version of projects is turned on or off and where you choose which roles can use it. Members with the built-in Admin role also see it as read-only. Owners, Primary Owners, and custom roles with Identity & Access set to "Can manage" can turn on Owner access from the role's Permissions tab.